**How long is a stakeholder summary allowed to be, and what goes in it?**

Under 200 words total, in four parts. The stakeholder-summary skill in the commercial-legal plugin of Anthropic's claude-for-legal repository marks this length cap as enforced. The parts are:

1. One paragraph giving the verdict and saying what the agreement is, in business terms and plain English.
2. One paragraph for the catch, meaning the thing the stakeholder would be surprised by later if nobody told them now.
3. A checklist of 2-3 items covering what the stakeholder actually needs to do.
4. A one-line close with approval timing.

The skill describes the result as the quick read before the stakeholder hits reply.